Maribel, an infrastructure engineer at a game studio, blocked out a sprint to write a loop that keeps telling the Claude API her sandbox machines are still busy with their assigned jobs. She can drop that task. Anthropic's SDKs and CLI include a pre-built environment worker, which orchestrates sessions with self-hosted sandbox environments and calls the environment work endpoints on its own.

One of those endpoints is Record Heartbeat, `POST /v1/environments/{environment_id}/work/{work_id}/heartbeat`, which records a heartbeat so that the lease on a work item is maintained. The work endpoints are documented as a reference only, and developers do not need to invoke them directly. Maribel's practical step is to run the pre-built worker from an SDK or the CLI and let it send the heartbeats.